**`/threads/{thread_id}/stream`: the thread stream path**

`/threads/{thread_id}/stream` is how the path of a session thread's event stream ends in Claude Managed Agents (beta). A session thread is one thread of a multiagent session, such as a subagent's. The suffix differs from `/events/stream`, which exists only at the session level. No `/threads/{thread_id}/events/stream` endpoint exists. The two valid stream routes are:

```text
GET /v1/sessions/{session_id}/events/stream
GET /v1/sessions/{session_id}/threads/{thread_id}/stream
```